The `issue` array of a FHIR OperationOutcome, the resource used for error responses, can hold more than one entry, so a single OperationOutcome can report multiple problems. The resource examples reference of the `fhir-developer` skill in Anthropic's Claude for Healthcare plugin shows two entries with code `required`, each naming the offending element in an `expression` array:

```json
{
  "resourceType": "OperationOutcome",
  "issue": [
    {"severity": "error", "code": "required", "diagnostics": "Observation.status is required", "expression": ["Observation.status"]},
    {"severity": "error", "code": "required", "diagnostics": "Observation.code is required", "expression": ["Observation.code"]}
  ]
}
```